Access Transparency (the Compliance API record of Anthropic personnel's access to your data) can take up to 2 hours to start recording in an organization carrying Enterprise Frontier Safeguards (EFS) customers' traffic, and access in that window might go unrecorded. A workspace created with EFS on has it on before the first request yet can still see the delay. In a workspace with existing traffic, requests sent soon after it turns on can remain uncovered as long as they're kept; moving that traffic to a new workspace avoids this. The rules cover Claude Platform, Claude Platform on AWS, and Claude Models on Google Cloud (Anthropic managed).